A legal operations specialist is documenting how her firm's tools behave and has two questions. Which component decides where a drafted memo is saved, and which one judges whether looking across client files is acceptable? In the employment-legal plugin from Anthropic's claude-for-legal repository, the matter-workspace skill does neither. It does not auto-route outputs: the substantive skill, the one doing the legal work, decides where to write. The matter-workspace skill tells it which matter folder is active, not what to put there. Nor does it decide whether cross-matter reading is appropriate. That is governed by the `Cross-matter context:` flag in the practice-level CLAUDE.md, `off` by default, and the skill's own wording is that "It reads the flag and obeys." Her notes can list the skill as the manager of matter folders and the active-matter line.